A commercial launch planner already knows how well the rival drugs work. What she needs is who will arrive first, how each one is given, which patients it misses and how it sells.

Each competitor record in `findings.json`, the Phase 2 research file of the asset-comps skill in Anthropic's anthropics/life-sciences repository, goes beyond efficacy and safety. It covers the stage with region, the detailed mechanism of action, and dose and route in `dosing_route`. Comparisons are made against the subject asset, the drug being analysed:

```json
"timeline": "[stated milestones, and whether it is ahead of, level with or behind the subject asset in development]",
"limitations": "[practical barriers, patient populations not served]",
"positioning": "[line of therapy, typical patient]",
"commercial": "[if marketed: publicly reported sales or market share]",
"differentiation_vs_subject": "[how it compares to subject asset]",
```

She reads `timeline` for who leads in development. The `commercial` field applies only to marketed drugs and uses publicly reported figures.